While reviewing a configuration change, an engineer at a music streaming service notices that the component forwarding Claude's tool calls is allowed to contact the entire internal address space. Only three playlist and catalog tool servers need to be reachable.

That component is the proxy in an MCP tunnel, the Claude Platform feature (research preview) that connects Claude to MCP (Model Context Protocol) servers. The setting to tighten is `upstream.allowed_ips`. It is the proxy's primary defense against SSRF, or server-side request forgery, in which a server is tricked into sending requests to addresses it should not touch. Its value should be the smallest CIDR ranges, which are blocks of IP addresses, that still cover the MCP servers. The engineer should look up where the three servers sit and replace the wide range with ranges that cover just those addresses.